**Who decides whether someone can get into the Claude Console when we use Claude Models on Google Cloud (Anthropic managed)? Our analyst has Claude Viewer and only wants to look around.**

Google Cloud IAM decides. Claude Models on Google Cloud (Anthropic managed), the Claude API run by Anthropic and reached through your Google Cloud project, has three predefined IAM roles: `roles/claude.viewer`, `roles/claude.user` and `roles/claude.admin`. Of those three, only `roles/claude.admin`, granted on the project, lets a person open the Claude Console. Your analyst's Claude Viewer role doesn't qualify, even for browsing. Moving them up to Claude User wouldn't help either, since someone holding only `roles/claude.user` is also unable to open it.